**`allow` and `deny`, the values of `result`**

`allow` and `deny` are the two values that `result` takes in a `user.tool_confirmation` event, the client's answer to a tool call paused for approval in Claude Managed Agents (beta `managed-agents-2026-04-01`). The value should come from one of two places: a person who is asked, or a rule the developer applies. For a run that nobody is watching, send `deny`. Answering `allow` to every paused call is never the right approach.

```json
{ "type": "user.tool_confirmation", "tool_use_id": "sevt_abc123", "result": "deny" }
```